**Q: Building on the Claude API rather than in a chat interface. Are skills an option there, including my own?**

They are. The README of Anthropic's anthropics/skills repository says that through the Claude API you can use Anthropic's pre-built skills and also upload custom skills. A skill is a folder of instructions, scripts and resources that Claude loads dynamically to improve performance on a specialized task. For the details of working with them over the API, the README points to the Skills API Quickstart at https://docs.claude.com/en/api/skills-guide#creating-a-skill. The API is one of three places the README lists for trying skills, the other two being Claude Code and Claude.ai.